A change to a ceiling or a starting policy in the openshell-policy quickstart (anthropics/claude-quickstarts, NVIDIA OpenShell) reaches new sandboxes only. The ceiling is the signed upper limit on an agent kind's network access, and the starting policy is the `policy.yaml` that sessions begin with. A sandbox that already exists keeps its rules. At its session's next work item it is checked against the ceiling, not against the new starting policy. After narrowing either file, stop the sessions that were already running.